A workload identity federation rule cannot be enabled for a workspace from a different organization, and a caller cannot enable another organization's rule for one of their own workspaces. Both sides of the pairing, the rule and the workspace, have to be part of the caller's organization. The Claude API places this condition on Add Federation Rule Workspace, which is called with `POST /v1/organizations/federation_rules/{federation_rule_id}/workspaces`.